`label_id` and `label_name` both identify a Microsoft Purview sensitivity label in Anthropic's Compliance API (beta, Claude Enterprise), but they differ in how they line up with Purview. The `label_name` value is the name stored in the file, and it can differ from the label's display name in Microsoft Purview. The `label_id` value is the label's GUID. To map each `label_id` to its display name, list your labels in Microsoft Purview.